**We see spend-limit checks timing out on a busy Claude apps gateway. Did a release do anything about that? And can gateway telemetry tell us which user sent what?**

Claude Code 2.1.274 covers both. The gateway's spend-limit check used to take four round trips to the database, and it now takes one, so fewer checks time out when the gateway is under load. The same release added `enduser.sub` to the telemetry that Claude Desktop and Cowork send through a Claude apps gateway. That field holds the IdP subject, meaning the subject identifier from your identity provider. The change concerns telemetry from those two apps, Claude Desktop and Cowork, as it passes through the gateway.